# Reading session events when an agent authenticates as itself

The event list of a Claude Managed Agents session shows whether a workload authorization grant worked. These grants, in beta and available by request, are short-lived JWTs that Anthropic signs and exchanges for an access token when a vault holds a `wag` credential for the MCP server. No contact with the server happens when the credential is created, so the first evidence arrives only after you message a session with a request that needs one of the server's tools, and approve the call if it asks for confirmation.

| What you see | When | Meaning |
| --- | --- | --- |
| `agent.mcp_tool_result` with the tool's output | Tool call | The call succeeded |
| `agent.mcp_tool_result` with `is_error` set | Tool call | The event form that a missing valid token or a rejected token takes |
| `session.error`, type `mcp_authentication_failed_error` | Connecting | A grant or token was refused |
| `session.error`, type `mcp_connection_failed_error` | Connecting | The token endpoint is unavailable |

A `session.error` of either type doesn't end the turn. The turn proceeds with the server's tools missing, so a finished turn is no proof that authentication succeeded.

The error flag's spelling depends on the SDK: `isError` for Java and PHP, `IsError` for C# and Go, `is_error` otherwise.

One possible cause of failure is volume. Anthropic signs only a limited number of grants per minute for each organization, and past that limit a call that requires a new token fails until the following minute.

After a success, look at the MCP server's logs or dashboard, if it has them, to see that the expected agent is credited with the call.